Nine headings divide the requirements for the sample shop in the `pr_review` example data of Anthropic's claude-cookbooks repository. Who may do what comes first, followed by orders, money, stock, shipping, messages, reports and files, and the API, with the web page last. Together these groups hold 35 rules, and the document that arranges them this way is the `RULES.md` file of tinyshop.